`kubectl scale` with `--replicas=0` stops the servers in a Kubernetes rollback of self-hosted Claude Managed Agents, and `kubectl wait` then holds until their pods are deleted, with a 90-second timeout. Both commands run in the `cma-server` namespace, and `$server` stands for the name of the server's Deployment:

```bash
kubectl -n cma-server scale deployment/$server --replicas=0
kubectl -n cma-server wait --for=delete pod -l anthropic.com/role=server --timeout=90s
```